Matching a set of discovered tools to the search that produced them, in a Claude API stream, is done by ID. After the pause during which the tool search tool runs, a fresh `content_block_start` event arrives whose block has a `tool_use_id` equal to the earlier `srvtoolu_...` call ID. That block is the `tool_search_tool_result`. Its `content` has the type `tool_search_tool_search_result`, and each entry in its `tool_references` names one tool:

```json
{"type": "tool_reference", "tool_name": "get_weather"}
```